**My SDK autocompletes `spend_limits`. Does that mean we can use it?** *We're on the Claude Console, not Claude Enterprise, and I have an admin credential.*

Seeing `client.beta.organization.spend_limits` in a current Anthropic SDK doesn't settle it. Spend limits are a Claude Enterprise endpoint, and Enterprise organizations call it with a scoped key that their primary owner creates in claude.ai, not with an `sk-ant-admin` key.

Console organizations have one path in: an early-access preview. Those included can use their admin credential to set, read, list and delete spend limits, both on the organization and on its workspaces. The preview covers only some Console organizations, so confirm that yours is one of them before building on it.